**Q: I'm tightening up error handling in a Python service that calls Claude. Does the Anthropic SDK give me anything structured about why a request failed or why a response stopped?**

It gained a field for each case in consecutive releases. For failed requests, the Anthropic Python SDK added an error type field to `APIStatusError` in version 0.87.0, released on 2026-03-31. For responses, version 0.88.0 added structured `stop_details` to message responses on 2026-04-01. Version 0.88.0 is the first release with both.

One later change matters if you use the beta types: version 2.25.0 (2026-12-22) made `stop_details` a union there, so check its type before reading a refusal's fields.